Deciding which inventory report is being asked for, in Anthropic's StockPilot workshop, comes down to wording. "Supplier review" points to the Monthly report, "the report" and "weekly review" to the Weekly one on Monday, and "run the check" and "the sweep" to the Daily one. Other requests count as Ad hoc, limited to what was asked. This mapping, along with the instruction that Claude infer an unstated cadence from the request's words, is in the weekly-report skill of the anthropics/cwc-workshops repository.